Pulling numbers from a folder of PDF invoices into one spreadsheet, or sorting a cluttered Downloads folder into clearly named subfolders, doesn't require uploading or dragging in files the way it might on the web. Claude can read the files where they are and save its results in the same place. To set this up, open the Claude desktop app, use the message box to add the folder, and give Claude permission to edit its files. Repeating jobs, such as a monthly invoice update, can be scheduled later.